**Sparse id_tokens and the Claude apps gateway**

With ADFS minimal tokens, the Okta org server or Keycloak lightweight access tokens, the id_token that reaches a Claude apps gateway may lack email or groups. The gateway can obtain the missing values with a request to `/userinfo`. Anything the id_token does state keeps priority, because the userinfo response is used solely for what is absent. The extra lookup is off until you set `oidc.userinfo_fallback` to `true` in `gateway.yaml`; its default value is `false`.